No ID has to be looked up before reading whether the Compliance API is enabled for an organization. The request path carries none, since an organization never has several of these records to choose from; there is one per organization. A resource of that kind is called a singleton, and in the Claude API the Compliance Settings resource is one. It is read through the beta endpoint Get Compliance Settings:

```
GET /v1/organizations/compliance_settings
```